**Q: I split my time between a genomics lab and a hospital software team, so I'm curious on both fronts. Does Anthropic have Agent Skills for health and life sciences?**

It does. Anthropic enhanced its healthcare and life sciences offerings with skills aimed at researchers, clinicians and healthcare developers:

- Bioinformatics bundles are skills for scVI-tools and Nextflow deployments, for managing genomic pipelines and single-cell RNA sequencing.
- Clinical trial protocol generation accelerates protocol development for clinical research.
- Scientific problem selection helps researchers identify and frame impactful research questions.
- FHIR development helps developers write more accurate code for health data interoperability.
- Prior authorization review cross-references coverage requirements, clinical guidelines and patient records, which Anthropic says cuts administrative burden and accelerates patient access to needed care.